TTFT, as Anthropic's latency optimization guide for the Claude API defines it, is the time until the first token of any kind, including a thinking token. Common usage often differs: many people apply the same four letters to the first output after Claude's thinking. The guide's name for that later moment is time to first visible output. When someone quotes a TTFT figure, the application's code or logs show which of the two is actually being timed.